**Why are there far fewer sign-in events than AWS requests?**

*I'm auditing our Claude Tag AWS role. I expected one CloudTrail sign-in per request, or at least per Slack thread, and the role session name means nothing to me.*

Both observations are normal. A sign-in gives Claude temporary credentials that last 1 hour, and Claude may reuse them for most of that hour across threads in the same channel. Not every request produces an `AssumeRoleWithWebIdentity` event as a result. The role session name is an opaque ID for the Claude session that signed in.

Repeated refusals also trigger a new sign-in: if AWS keeps answering requests with 403, Claude signs in again within about five minutes.